Before she recommends anything to her members, the coordinator of a regional writers' guild checks who made it. Her members distrust AI training that has no educators behind it, and she wants names she can put in the newsletter.

For Claude Academy's "AI Fluency for creative work", she can list three parties. Anthropic wrote and developed the course in partnership with two academics: Professor Rick Dakan, from Ringling College of Art and Design, and Professor Joseph Feller, from University College Cork. Dakan and Feller created the AI Fluency Framework, the model of four competencies (Delegation, Description, Discernment and Diligence) on which the course is based. An accurate newsletter line would credit Anthropic together with both professors and mention that the framework being taught is theirs.